Patient-specific details in a HIPAA-ready Claude API application have one proper location, which is message content, because that is where HIPAA safeguards apply. They should never be written into a schema's property name, `enum` value, `const` value, or `pattern` regular expression. This ban on protected health information (PHI) in JSON schema definitions holds whenever you use structured outputs or tools with `strict: true`, since the API caches the compiled schemas apart from messages and does not give them the same PHI protections.